**`APIConnectionError` placement in the Claude API TypeScript SDK**

`Anthropic.APIConnectionError` represents a network failure, and in the TypeScript SDK it is a subclass of `Anthropic.APIError`. It must therefore be tested before `APIError`. The full `instanceof` order is `NotFoundError`, `RateLimitError`, `APIConnectionError`, `APIError`. In the code below, `err` is the value caught from a Claude API call.

```typescript
if (err instanceof Anthropic.NotFoundError) {
  // 404
} else if (err instanceof Anthropic.RateLimitError) {
  // 429
} else if (err instanceof Anthropic.APIConnectionError) {
  // network failure
} else if (err instanceof Anthropic.APIError) {
  // other API error
}
```